**Raw HTTP calls to agents, sessions, environments and tunnels**

Without an SDK, a caller of these beta Claude API endpoints has to attach a feature-specific beta header to each request, not only the first. With an SDK there is nothing to attach, because `client.beta` handles it. A request to `/v1/tunnels`, the MCP tunnels endpoint, carries:

```http
anthropic-beta: mcp-tunnels-2026-06-22
```

A request to `/v1/sessions`, `/v1/environments` or `/v1/agents`, which are Claude Managed Agents endpoints, carries:

```http
anthropic-beta: managed-agents-2026-04-01
```